**Q: Didn't SessionStart, UserPromptSubmit and PreCompact all ship together when Claude Code hooks launched?**

No. Hooks themselves were released in Claude Code 1.0.38 on June 30, 2025, and those three hook events were added one at a time during July 2025:

- **PreCompact** came first, in version 1.0.48 (July 10, 2025).
- **UserPromptSubmit** followed in version 1.0.54 (July 19, 2025). The same release added the current working directory to hook inputs.
- **SessionStart**, for new session initialization, arrived in version 1.0.62 (July 28, 2025).

A hook setup that relies on all three events therefore needs 1.0.62 or later, while one that only uses PreCompact goes back as far as 1.0.48. Run `claude --version` to see which build you have.